Tunde builds the internal onboarding tool for a university's IT office. Whenever a department comes on board, he needs the tool to add one more domain entry to the organization's Claude setup, without anyone assembling an HTTP request by hand.

The Anthropic TypeScript SDK has a beta method for adding a domain to a Claude Tag bundle. A bundle is an organization-level Claude Tag resource that holds nested resources, domains among them. Tunde passes the bundle's ID first, followed by the request parameters:

```ts
const domain = await client.beta.organization.claudeTag.bundles.domains.create(
  bundleID,
  { ...params },
);
```

In this snippet `client` is the SDK client and `params` stands for the request parameters. The call sends POST /v1/organizations/claude_tag/bundles/{bundle_id}/domains, and its result is a `BetaClaudeTagBundleDomain`. The first argument identifies the parent bundle, because the path ends at the bundle's collection of domains.